Sunil joined a parcel-tracking startup whose backend calls the Claude API through a client SDK. The engineers also write code with Claude Code, and the support staff use Claude Apps. He was asked to set up bookmarks so the team can follow changes to all of it, and he assumed one link would do.

He needs three. The Claude Platform release notes, at https://platform.claude.com/docs/en/release-notes/overview, record changes to the Claude API, the client SDKs and the Claude Console. Entries run newest first, so the top of the page holds the latest changes. Claude Code updates are kept separately, in the CHANGELOG.md of the `claude-code` repository at https://github.com/anthropics/claude-code/blob/main/CHANGELOG.md. Release notes for Claude Apps are published in the Claude Help Center, at https://support.claude.com/en/articles/12138966-release-notes.